An open-source maintainer has found what he believes is a security hole in a plugin he uses to check his library for bugs. His reflex, after years on GitHub, is to click "New issue" and describe it there.

For the Claude Security plugin for Claude Code, that is the wrong route. The plugin's security policy says not to open a public GitHub issue for a security report. Security issues are to be reported privately, through Anthropic's responsible disclosure program. The current reporting channel is listed at https://www.anthropic.com/responsible-disclosure-policy, and the same page holds the program's safe-harbor terms. So he leaves the issue tracker of `anthropics/claude-plugins-official` alone, opens the disclosure page, reads the terms, and sends his report through the channel named there.